A team lead at a small game studio wants an agent that looks through the codebase and reports on unused assets. She has two requirements: the run should be capped in length, and the agent should be given tools for reading and searching.

Two `query()` options in the TypeScript Claude Agent SDK cover these points. `maxTurns` sets the maximum number of conversation turns; the SDK's Hello World example gives its default as 100. `allowedTools` is an array of the names of the tools that the agent can use. She lowers the turn count and lists one file tool and two search tools:

```typescript
import { query } from '@anthropic-ai/claude-agent-sdk';

const q = query({
  prompt: 'List image assets that no code file refers to',
  options: {
    maxTurns: 20,
    allowedTools: ['Read', 'Glob', 'Grep']
  }
});
```

If the agent later hits permission errors on file operations, `allowedTools` is one of the settings to check.